**Q: Two different POSTs on plugins in the Claude Enterprise Plugins API are confusing me. Which creates a plugin, and what does the other do?**

The difference is whether the path has a plugin ID. These are the five plugin endpoints:

```
GET    /v1/organizations/plugins
POST   /v1/organizations/plugins
GET    /v1/organizations/plugins/{plugin_id}
POST   /v1/organizations/plugins/{plugin_id}
DELETE /v1/organizations/plugins/{plugin_id}
```

`POST` without an ID uploads a new plugin. `POST` with `{plugin_id}` chooses which version members are served, so you use it to promote a newer version or roll back to an older one. The first `GET` lists the organization's plugins, the second looks up a single one, and `DELETE` removes it. With your Enterprise Admin API key, the `GET` calls accept `read:plugins` and the others accept `write:plugins`.